**Separating work orders from commentary in Claude's reply**

Only some blocks in a Messages API response ask the application to do something. To find them in Python, iterate over `response.content` and keep the blocks for which `content.type == "tool_use"` is true. Pass each one to your own handler function, store what it returns as `result`, and wrap that for the trip back to Claude:

```python
{"type": "tool_result", "tool_use_id": content.id, "content": result}
```

This is the last of the four steps in implementing the text editor tool, `str_replace_based_edit_tool`: processing Claude's responses.